**Connecting a language model to external tools and data**

For a language model such as Claude to work with tools and data sources outside itself, the two sides need an agreed way to communicate. Standardized protocols, standardized transports, and standardized message formats provide that common ground, and the standard that supplies them is the Model Context Protocol (MCP).